Claude 101 and AI Fluency: Framework and foundations are the two Claude Academy courses in which most videos are dubbed, with audio in German, French, Japanese, and Korean. Almost everywhere else on Anthropic's learning site the video plays in English, and that includes Spanish and Chinese pages. A video's transcript, when one exists, is usually translated.